`.env` (Docker Compose) and `values.yaml` (Helm) are the files where an engineer enters the ID and domain of a Claude Enterprise MCP tunnel. The stack's setup component can't tell when the domain in them is wrong. For that reason, ask an Owner to compare both values with the tunnel's page in claude.ai. The ID starts with `tnl_`, and the domain looks like `abc123.tunnel.anthropic.com`.